**I've spent years writing alert rules for monitoring tools. I assume Sazabi needs me to configure monitors before it catches anything, right?**

No, not according to Sazabi's listing in the Claude marketplace. The listing says that Sazabi, an AI-native observability and security platform, detects bugs, outages and unusual activity automatically, "with no monitors to set up." It describes three steps. First, Sazabi ingests logs and traces from across a user's stack. Second, it detects problems in that data on its own. Third, it investigates those bugs, outages and unusual events to find the root cause. This account of how detection works is the listing's own description of the product.